Anyone looking for an open-source option for company and market research in the Claude marketplace can find one whose listing declares it open source. The AI skills in this plugin are described as researching any company and tracking the movements of competitors, among other tasks, and the plugin goes by the name LMTY Skills.